The "Delete slides first" rule of Anthropic's ppt-template-creator skill (financial-analysis plugin, anthropics/financial-services repository) says that the PowerPoint template skills it generates should always clear the template's existing slides before adding new ones. The generated SKILL.md carries python-pptx code for this, run right after the bundled template is opened:

```python
prs = Presentation("path/to/skill/assets/template.pptx")

# DELETE all existing slides first
while len(prs.slides) > 0:
    rId = prs.slides._sldIdLst[0].rId
    prs.part.drop_rel(rId)
    del prs.slides._sldIdLst[0]
```